An authorization request containing `idp_hint=claude` didn't necessarily come from Claude, since adding the parameter to a URL is open to anyone. It proves neither who the person is nor which OAuth client is asking. A connector that uses the beta for signing in with Claude therefore gives the person a place to check: a page listing the name of the client, the host in its `redirect_uri`, and the email address on their account with the product. That page is the permission screen, and it's never skipped.